# How to Create Dedicated Accounts for Claude Tag Connectors

The credential you attach to a Claude Tag connector becomes Claude's account in that tool, and anyone in a Slack channel where the connector applies can use it through Claude. Do not connect your personal login, and do not reuse a shared bot key. Create an identity that you control, specifically for the agent, in each service.

1. **Identify the service type.** The recommended pattern depends on it.
2. **For Google Workspace (Drive, Calendar, Docs),** create a virtual user such as `claude@yourcompany.example.com` and share the folders and calendars it needs. If you use a GCP service-account key with domain-wide delegation, restrict the delegation to that single subject and the minimum OAuth scopes. Unrestricted, domain-wide delegation can impersonate any user in your domain.
3. **For SaaS tools with native service accounts (Datadog, Snowflake, Sentry),** create a service account in the tool's admin, scope it to the project or a read-only role, and use its API key.
4. **For SaaS tools without service accounts (Linear, Asana),** create a dedicated user seat for the agent and use a personal access token from that seat.
5. **For cloud APIs (AWS, GCP),** create a dedicated IAM principal with the narrowest policy that covers the work.

Each dedicated account brings two benefits. The agent's activity stays separately auditable in that tool's logs, and you can revoke the agent's access without touching anyone else's.